**Q: If I delete a Slack channel, what does Claude Tag forget?**

Deleting the channel deletes its Claude Tag sessions and transcripts, including earlier sessions Claude had archived there. It also deletes the channel memory and the channel's scope (its Claude Tag settings, such as custom instructions), along with the routines and artifacts that belong to that scope.

Two kinds of data survive. Workspace notes that Claude saved from a public channel aren't tied to the channel, so they stay until you delete them or disconnect the workspace. The same is true of anything created under the workspace scope instead of the channel's own scope. Something Claude learned in a public channel can therefore outlive that channel.